For repeated context, prompt caching is the Claude API cost optimization to choose. It fits a large text, such as 50KB of context, that is sent again and again. The request has three parts: the large text goes in `system`, the current question goes in `messages`, and `cache_control` is set on the request. The first call costs full price, and later calls pay less for the cached portion. In TypeScript:

```typescript
const response = await client.messages.create({
  model: "claude-opus-5-6",
  max_tokens: 16000,
  cache_control: { type: "ephemeral" },
  system: rulebookText, // about 50KB, the same on every call
  messages: [{ role: "user", content: "How is a tie resolved?" }],
});
```